**What new warnings or displayed details did Claude Code 2.1.332 add for VS Code users?**

Three additions stand out in Claude Code 2.1.332 for VS Code. First, a warning appears when restoring a conversation with `/rewind` in the side bar stops a self-paced `/loop`. Second, the rows of Manage plugins now include the installed version of each plugin. Third, a notification appears in more cases when closing a proposed diff leaves the edit unapplied. Alongside that last addition, the release stopped the diff notifications on a split copy of a diff that has already been answered.